GitHub access is what Claude Managed Agents calls a session's ability to reach GitHub. It consists of two mechanisms. Repositories are mounted in the sandbox, the environment where the agent uses its tools. Pull requests are handled through the GitHub MCP server. A session that deals with both code and pull requests therefore relies on the mount for the first and the MCP server for the second.